**The default branch in a smart-home controller**

Voice commands in a smart-home app become device actions through tool calls that must follow a fixed schema. The handler checks why each response ended, and any unfamiliar reason falls into a branch that simply carries on. The team plans to adopt a newer Claude model.

That branch needs a new case. As of December 21, 2026, a response using strict tool calls or structured outputs could, in rare cases on models later than Claude 5.5, stop with the new stop reason `schema_enforcement_failed`. It means that the output didn't match the developer's schema, so the controller shouldn't treat the result as a valid device command.

The preparation belongs before the model switch: handle `schema_enforcement_failed` in code and update the SDK. The guides Troubleshooting structured outputs and Nonstandard keywords were also recommended reading at that stage.